A release manager at a media company has a rule that two senior engineers sign off on every change. When someone proposes letting Claude look over GitHub pull requests, he worries that it will either wave code through without the humans or stop an urgent fix from merging.

Code Review for Claude Code does neither. It analyzes the pull request and posts findings as inline comments on the lines where it found issues, but its reviews don't approve or block the pull request. Existing review workflows stay intact, so the two-engineer sign-off continues as before, and the engineers read Claude's comments as additional input. The company can use Code Review if it is on a Team or Enterprise plan and doesn't have zero data retention enabled.